# Questions from a team extracting form fields with Claude vision

**Should we rescale Claude's coordinates afterward or shrink the image first?**
Shrink it first whenever you can. The Claude API resizes an image that exceeds the model's limits, and the coordinates describe that resized version. If you upload an image already at the size Claude would pick, your copy and Claude's copy are identical and no conversion step remains. A 1920×1080 capture, for instance, goes to a standard-tier model as 1456×819.

**Claude pads images to a multiple of 28 pixels. Do we add that border?**
No. Send the resized image as it is. Claude adds the padding on the bottom and right edges, and the origin `(0, 0)` stays at the top-left corner.

**How should the prompt be worded?**
Name the unit and the format: "Return the click point for the Submit button as `[x, y]` in pixel coordinates." The answer then applies directly to the uploaded image.

**Our database stores positions as fractions. What is the divisor?**
Use the width and height of the image you uploaded. For a point `[728, 273]` on the 1456×819 upload, compute 728 / 1456 = 0.5 and 273 / 819 ≈ 0.333. The original 1920×1080 is the wrong divisor, and so is the padded 1456×840.

**The Token counting endpoint returned a number for our image. Will the Messages API accept it?**
That is not guaranteed. Token counting works out an estimate from the image's dimensions and does not process the image fully. An image can be counted without complaint and then be refused by the Messages API because it breaks the request limits.